**Is there a Claude plugin for finding sales leads and getting them into an outreach campaign?**

Yes. Unify is a plugin listed in the Claude marketplace at claude.com/marketplace/plugins/unify, and it covers that job. Its listing describes it as a way to "Find, enrich, and sequence prospects from 40+ data sources," and says all three steps happen in one chat. Finding means locating people to contact, enriching means adding details such as verified emails and phone numbers, and sequencing means preparing the outreach messages for those prospects. The marketplace page has an "Add to Claude" button for the plugin.